"The AI investment firm", an Anthropic guide, describes how agents support an investment firm's regulatory filings. Its examples are Form PF and Form ADV in the US, and Annex IV reports under the AIFMD in the UK and EU. For filings like these, agents assemble the data and draft a comparison with the prior filing, which goes to the preparer.